A startup's only lawyer has a customer's MSA and the company's contract playbook sitting in her Claude Cowork working folder. She needs ratings and edits that she can act on, and isn't sure how to phrase the request.

The recommended contract redlining prompt for Claude Cowork is:

```
Review this MSA clause by clause against our contract playbook. For each clause, mark it green, yellow, or red against our standard, explain why in one or two sentences, and where it's yellow or red draft the redline and the rationale for opposing counsel.
```

It sets the playbook as the standard, limits each explanation to a sentence or two, and requests redlines only for yellow and red clauses. The prompt works without the Commercial Legal plugin, so she can use it even if an admin hasn't made the plugin available yet.